**A plugin setting that stopped reaching its script**

Isabel maintains a Claude Code plugin that posts build notices to an address each user configures. After users updated Claude Code, the notifier began failing with an error instead of running. Its `command` string contains `${user_config.webhook_url}`, and it has no `args`.

Without `args`, a command hook is in shell form, where a shell parses the string. Before v2.1.207, shell-form plugin hook commands also substituted `${user_config.*}` values. Now a shell-form plugin hook whose `command` references them fails with an error. Substitution happens in exec form only: the value goes into `command` and each `args` element as a plain string, so no shell re-parses it. Setting `args` makes the switch:

```json
{
  "type": "command",
  "command": "node",
  "args": ["${CLAUDE_PLUGIN_ROOT}/scripts/notify.js", "${user_config.webhook_url}"]
}
```